**Q: Before I write any code for a Zoom Team Chat integration, what should already be done?**

The Zoom plugin's Team Chat setup guide, in the anthropics/knowledge-work-plugins repository, has a checklist to verify before development. Every app should meet these conditions:

- It was created as a **General App (OAuth)**, not Server-to-Server.
- An appropriate App Management Type is selected (Admin-managed or User-managed).
- The OAuth redirect URL is configured.
- URLs are added to the OAuth allow lists.
- All required scopes are added and all required credentials obtained.
- A `.env` file holds the credentials.
- The app has been successfully added to your account.

Chatbots have two extra items. Team Chat must be enabled in the Surface tab, and Team Chat Subscription, which holds the slash command and webhook settings, must be configured.